**I'm new to the Claude marketplace and noticed that Qodo Standards says "Verified" next to it. I assumed that means Anthropic built the plugin itself. Did I get that right?**

No, the label means something different. Verified is the developer tier shown on the Qodo Standards plugin's listing in the Claude marketplace, and the marketplace defines it this way: "Verified plugins come from developers whose identity Anthropic has verified." The tier therefore tells you that Anthropic has confirmed who the plugin's developer is. That definition concerns the developer's identity. Qodo Standards, the plugin that carries this tier, provides optional Qodo rules discovery and standards administration workflows and is listed under Engineering and Code.